Picking between the Anthropic managed and Google managed versions of Claude on Google Cloud makes no difference to automated tool execution in the SDK, and Microsoft Foundry matches them. Each of these three platforms supports it through a single API, the Messages API, in beta. A developer who also needs it for Managed Agents has to look to the Claude API or Claude Platform on AWS. The SDK helper in question, which runs tools when Claude calls them, is the tool runner.